**Starting a team's conversations on a specific Claude model**

An Enterprise admin can have new conversations for one custom role begin on a model other than the organization default. The desired model has to be one the role can already use, which means granting access to it comes first. After that, the admin opens the role in Organization settings > Roles, goes to the Models tab and makes the selection under Default model. Making a selection there is optional in Claude Enterprise.